Only some events in a streamed Claude Messages API reply carry text. The rest describe the reply: where it starts, where it ends, and why Claude stopped. The text-bearing `content_block_delta` events do not always break between words, so a single piece may end mid-word. Python code that wants just the words can leave the sorting to the Anthropic Python SDK, which reads all the events and hands over text alone through `stream.text_stream`. Here `stream` comes from `client.messages.stream()`:

```python
for text in stream.text_stream:
    print(text, end="", flush=True)
```